An event company plans to push a venue-checklist plugin update during a conference, and the developer assumes staff will keep the old version until the new one clears its security check.

On an unpinned plugin, they normally will not. With content scanning on in claude.ai, a version uploaded through the Claude Enterprise Plugins API never waits for its scan, which runs in the background. Once the upload becomes the served version, members lose the plugin until its `content_scan` reads `completed` with `pass` or `warn`. No earlier version is served in its place.

To avoid the gap, he pins the organization-owned plugin before uploading, by sending `POST /v1/organizations/plugins/{plugin_id}` with `served_version_id` set to the current version. The upload is then stored unserved, and he reads the version for its scan result before choosing it. A pin cannot be undone, so later API uploads will also need choosing.